**Renaming an MCP server means editing two fields**

A developer who changes a server's label from `"my-server"` to `"helpdesk"` in a Claude API request has two places to update. With the beta MCP connector in the Anthropic Go SDK, the server definition and the toolset have to agree on one string. Holding it in a single variable keeps them aligned. The fields in question are `Name` on `anthropic.BetaRequestMCPServerURLDefinitionParam` and `MCPServerName` on `anthropic.BetaMCPToolsetParam`.

```go
serverName := "helpdesk"

servers := []anthropic.BetaRequestMCPServerURLDefinitionParam{
    {URL: "https://mcp.example.com/mcp", Name: serverName},
}
tools := []anthropic.BetaToolUnionParam{
    {OfMCPToolset: &anthropic.BetaMCPToolsetParam{MCPServerName: serverName}},
}
```